A bike-share support bot gets intermittent 400 errors from the Claude API. The logs show a pattern: failures occur when a docking station goes offline right after Claude has answered, and the backend immediately attaches an operator notice to the end of the history.

The notice is a mid-conversation `role: "system"` message, available on models that accept system messages, and it has placement rules. It follows the newest user message. A user message that holds tool results counts, so the notice can be added during a tool loop. When Claude's turn is last, the application has to wait until the next user message is in place. A request that breaks the placement rules gets a 400 error.

The backend now holds the station notice until the rider writes again or tool results arrive, appends it after that user message, and keeps it there on later requests.